A gallery view in Marco's Windows fitness-class app stops filling in partway through a busy session, and his log shows only a small integer. He needs to know what that number means.

The number came from `onVideoCanvasSubscribeFail`, the Zoom Video SDK for Windows callback that reports why a canvas subscription failed. The Windows API reference in the partner-built Zoom plugin (anthropics/knowledge-work-plugins) lists the possible values:

```cpp
enum ZoomVideoSDKSubscribeFailReason {
    ZoomVideoSDKSubscribeFailReason_None = 0,
    ZoomVideoSDKSubscribeFailReason_HasSubscribe1080POr720P = 1,
    ZoomVideoSDKSubscribeFailReason_HasSubscribeTwo720P = 2,
    ZoomVideoSDKSubscribeFailReason_HasSubscribeExceededLimit = 3,
    ZoomVideoSDKSubscribeFailReason_HasSubscribeTwoShare = 4,
    ZoomVideoSDKSubscribeFailReason_HasSubscribeVideo1080POr720PAndOneShare = 5,
    ZoomVideoSDKSubscribeFailReason_TooFrequentCall = 6
};
```

There are seven values, numbered 0 through 6. If Marco logged a 3, the reason is `HasSubscribeExceededLimit`; a 2 is `HasSubscribeTwo720P`, and a 4 is `HasSubscribeTwoShare`. A 6 is `TooFrequentCall`, which the reference handles with a `Sleep(200)` between subscribe calls.